**Sign-in flow**

**Sign-in flow** is an OAuth field on a Claude Desktop managed MCP server. It becomes visible only after **Tenant ID**, the Directory (tenant) ID for a single-tenant Microsoft Entra app, has been entered. Its default value is **System browser**. The alternative, **OS identity broker (WAM / Company Portal)**, is the one to select when the organization's devices have the OS identity broker.